**I never touched the server checks setting, yet my Claude Desktop report shows `not_requested`, `betas_disabled`, `switch` `off`. Isn't it on by default?**

It's on by default in current versions of Claude Desktop, but earlier versions have it off when the key isn't set. This line means **Server-side Auto mode checks** (`inferenceGatewayAutoModeServerChecks`), the setting that has sessions ask the provider behind your LLM gateway to review Auto mode actions, is off on this device. There are three possible causes: it was turned off, Claude Desktop can't read the key's value, or the device runs an earlier version without the key set. Turn the setting on for the device. On an earlier version, updating Claude Desktop is an alternative.